Reports that change shape from one Claude API call to the next can be steadied through the prompt. A developer can spell out the format exactly, show examples of the wanted output, base Claude's answers on retrieved material, or begin the `Assistant` turn with the desired structure. That last method, called prefilling, is unsupported on Claude Mythos Preview and on Claude 4.6 and later. Together these are Claude Platform's prompting techniques for output consistency. Schema-conforming JSON is the exception: it calls for structured outputs unless a schema is too restrictive for the job.